Kwame is building a small status report and only wants a handful of the places a Bundle is attached in Slack, not the whole list. A teammate working on a full inventory wants the opposite: every attachment, with nothing cut off.

Both needs are handled by `max_items`, an optional Number argument on the `anthropic_beta_claude_tag_bundle_targets` data source of the Anthropic Terraform provider (public beta). It sets the maximum number of items to fetch. Kwame caps his lookup at ten:

```hcl
data "anthropic_beta_claude_tag_bundle_targets" "sample" {
  bundle_id = "capp_..."
  max_items = 10
}
```

His teammate simply leaves `max_items` out. When the argument is unset, all items are fetched. Setting it to 0 has the same effect: 0 means fetch everything, not fetch nothing.